Aiko is a student writing her first program that receives Claude's replies bit by bit through Amazon Bedrock. She printed everything that arrived and found differently labelled items mixed together, many of them holding no text she would show a reader. She wonders whether something is broken.

Nothing is wrong. The stream returned by Bedrock's `converse_stream` function yields several types of events, and each serves a different purpose. The types include:

- `messageStart`
- `contentBlockStart`, which marks a new content block
- `contentBlockDelta`, which holds the generated text chunks
- `contentBlockStop`
- `messageStop`
- `metadata`

In Python, an event's type can be tested by checking for its name in the event, as in `if "contentBlockDelta" in event:`. For basic text generation, that is the only type Aiko's program needs to act on.